**Decision guide: who or what settles each question in a DSAR**

Anthropic's claude-for-legal repository includes a privacy-legal plugin whose dsar-response skill drafts replies to Data Subject Access Requests (DSARs), meaning requests to access, delete, port or correct personal data. These questions show where the skill hands a matter to someone else.

**Does an escalation trigger apply?** Following the escalation table in the plugin's CLAUDE.md configuration file, the skill tells Claude to escalate in any of five situations:

- The requester is, or might be, a plaintiff, opposing counsel or journalist.
- The scope is unusual, as in "all data including internal communications about me".
- A litigation hold covers the individual's data.
- The requester is disputing a previous DSAR response.
- Any regulator is cc'd or mentioned.

**Is it a deletion request for data under a litigation hold?** The skill labels that combination a conflict, and a lawyer decides it.

**Is an exemption a close call?** The skill does not make exemption calls on close cases. It flags them for a lawyer.

**Do systems need to be searched?** A human or a connected tool runs the actual queries. The skill walks through the checklist and does not query systems directly.

**Which deadline governs?** Look at the `## DSAR process` section of `~/.claude/plugins/config/claude-for-legal/privacy-legal/CLAUDE.md`. Where it records an internal SLA (the team's own response target) that is tighter than the legal deadline, the skill works to the internal SLA and notes the legal deadline as the backstop.

**Is the draft finished?** Sending is a human's job. The skill drafts the response, a human reviews it, and a human sends it.